`search_result_location` is the citation type that the Claude Messages API attaches to text drawn from a `search_result` block. Consider a result titled "API Documentation", the first in its request, with three text blocks on authentication, rate limits and error handling. A citation of the middle block has the shape below: the range starts at block 1 and stops before block 2, so `cited_text` holds only the rate-limits sentence.

```json
{
  "type": "search_result_location",
  "cited_text": "Rate Limits: The API allows 1000 requests per hour per key.",
  "source": "https://docs.company.com/api-guide",
  "title": "API Documentation",
  "search_result_index": 0,
  "start_block_index": 1,
  "end_block_index": 2
}
```